**Administrator briefing: the Claude Desktop Code tab on Team and Enterprise plans**

Administrators who roll out Claude Code in the Claude Desktop app should settle these points first.

**Permission modes.** The Code tab offers Manual, Accept edits, Plan, and Auto. The `dontAsk` mode is available there only when it is set as the default, whereas the Claude Code CLI has every mode, `dontAsk` included.

**Bypass permissions.** This mode can also show up for users on Team and Enterprise plans. To keep it off there, set `permissions.disableBypassPermissionsMode` to `"disable"` in managed settings. Pro, Max, and Ultra plans work differently, because the user enables the mode with a toggle in Settings.

**Providers.** Desktop talks to Anthropic's API by default and can be routed through a gateway. An organization that wants the Code tab on Amazon Bedrock, Google Cloud's Agent Platform, Microsoft Foundry, or a self-hosted LLM gateway uses Claude Desktop on 3P. The CLI supports Amazon Bedrock, Google Cloud's Agent Platform, and Microsoft Foundry as third-party providers.

**Updates.** Users normally update through **Claude > Check for Updates…** on macOS, **Help > Check for Updates…** on Windows, or the Store for a Microsoft Store install. Turning off auto-updates for the organization hides **Check for Updates…**, and users then have to ask their administrator for each update.

**Configuration help for users.** Built-in commands that open an interactive terminal panel act differently in the Code tab. Typing `/config` brings up **Settings > Code** or **Settings > Claude Code**, and some others, such as `/ide`, answer `isn't available in this environment`. For permission rules and configuration, direct users to edit the settings files or to run the commands in the standalone CLI.